**`partial_json` fragments become input only after concatenation**

`partial_json` holds one piece of a Claude tool call's input inside an `input_json_delta` streaming event. To obtain the full input, join the pieces in order and parse the combined string once `content_block_stop` closes the block. Wrap that parse in error handling. Under fine-grained tool streaming (`eager_input_streaming: true` on the tool), the Claude API does not validate what it streams, so the complete string is not guaranteed to be valid JSON.